"Our agent runs on Claude, so the pods must need Anthropic's address," reasons a developer at a hiking-map company. The agent's commands fetch elevation data from one host and packages from another, and nothing else should be reachable.

The fit in self-hosted Claude Managed Agents on Kubernetes is `egress.mode: gateway`, set in `cma-values.yaml`. Each sandbox pod then reaches your servers, the dispatcher that assigns sessions, and only the hosts you list, through the egress gateway. Here the list holds two hosts.

`api.anthropic.com` stays off it. Your server makes the model calls, so these sandboxes don't need that address, and code that brings its own Developer API key can send data out through it. Every other entry deserves the same check: sandbox code can send data to any listed host that accepts uploads, a Git host being one example.